Take a request to Claude Haiku 5.5 with 90,000 tokens read from the prompt cache and 20,000 tokens newly written to it. Haiku 5.5 charges higher rates once a prompt exceeds 100,000 tokens, and this request does: the read and written tokens add up to 110,000. Caching lowers the price of reused tokens but does not remove them from the count. The rule for any Claude model priced by prompt length is that cache reads and cache writes both count toward prompt length.